**Collecting reports that arrive at different moments**

Mei-Lin's price-comparison agent sends three workers to different suppliers, pauses once for replies, and writes its answer with only the fastest reply in hand.

The Claude Cookbook recipe "Async multi-agent orchestration" (June 2026, Anthropic Python SDK with `asyncio`) shows how collection works in its async subagents pattern. The lead, the agent coordinating the helpers, blocks on the recipe's `wait_for_message` tool, which returns `woke: new messages` as reports arrive:

```
[lead] wait_for_message({}) → woke: new messages
[lead] ← received from helper1: done, slept 1s
```

In the sample run with Claude Opus 4.8 (`claude-opus-4-8`), the helpers slept 1, 2 and 3 seconds, so they finished at different times. The lead therefore called `wait_for_message({})` three times and received one report per call, from helper1, then helper2, then helper3. Its prompt told it to "collect all three reports", wording Mei-Lin can borrow for her suppliers.